# Which counts are exact over a date range? A guide to List User Activity

`GET /v1/organizations/analytics/users` (Claude Enterprise plan, API key with the `read:analytics` scope) can report one day with `date` or roll up a window with `starting_date`. In that date-range mode, the counts of distinct things differ in precision, so check the category before quoting a number.

**Quote these as exact.** In `chat_metrics`, both `distinct_artifacts_created_count` and `distinct_projects_created_count` count creations. A creation belongs to exactly one day, so daily counts never overlap and their sum is the exact number of distinct creations in the window. The same holds for `artifacts_created_count` in `claude_code_metrics.core_metrics` and in `cowork_metrics`, where an artifact counts once, on the day a session first saves it. Those two fields are counted from 2026-08-17 and read 0 on earlier days, so a window that reaches further back contains no earlier artifacts.

**Treat this one as true in practice.** On aggregated rows and in date-range mode, `claude_code_metrics.core_metrics.distinct_session_count` is a sum of per-day distinct counts. A Claude Code session essentially never spans a UTC day, which makes the sum the true distinct count in practice.

**Label these as approximate.** Six `chat_metrics` fields have a typical error under 2% over a range:

- `distinct_conversation_count`
- `distinct_projects_used_count`
- `distinct_shared_artifacts_viewed_count`
- `distinct_skills_used_count`
- `distinct_connectors_used_count`
- `distinct_files_uploaded_count`

All six are also null on aggregated rows where a distinct count cannot be computed.

A quarterly report can therefore state projects created as a precise figure, but it should mark projects used as an estimate.